**The three buckets of NDA triage in the commercial-legal plugin**

Anthropic's claude-for-legal GitHub repository includes a commercial-legal plugin, and its nda-review skill sorts inbound non-disclosure agreements (NDAs) into three buckets. GREEN means route to signature. YELLOW means the NDA needs a lawyer's eyes on specific items. RED means stop and talk to legal first.

These bucket definitions are stable. The criteria that fill them are not fixed in the skill: they come from the team's playbook, its recorded positions on contract terms, kept in `~/.claude/plugins/config/claude-for-legal/commercial-legal/CLAUDE.md`.

An NDA is GREEN when two conditions hold together. It must satisfy every position in the playbook, and none of its terms may trigger a RED flag under that playbook. The skill names examples of the checks a playbook typically covers: mutuality, term length, survival period, carveouts, governing law, restrictive covenants and fee-shifting. Claude is instructed to confirm each check against the CLAUDE.md config before calling GREEN.

YELLOW covers two situations. In the first, one or more terms deviate from the playbook but are not categorical deal-breakers. In the second, the NDA contains a term the playbook doesn't address. Either way, each item is surfaced individually so the approver can make the call.

RED applies when the NDA hits a position on the playbook's "never accept" list, or when the structure of the agreement is incompatible with the team's standard posture. The skill gives three examples: a one-way NDA where the playbook requires mutual, a perpetual term where the playbook caps at a finite period, and governing law that appears on the "never" list.